**Q: Account numbers are masked in Claude for Financial Advisors. How does the read look an account up, then?**

Masking and lookup are handled separately. The plugin's account-only systems rules, written for systems such as custodians, require each account number to be masked in everything shown to the advisor or written into a document, and never shown in full. The read, which pulls data from the system, still needs a way to look each account up, and it gets one in its dispatch, the message that sends it out. Where the system gives its own key for an account, that key goes in the dispatch. Otherwise the dispatch carries the full account number.